`hooks/kill-switch.sh` and `hooks/steer.sh` are the two operator-control hooks in anthropics/cwc-long-running-agents, included for watching a loop run or intervening mid-stream. The kill switch halts every tool call while an `AGENT_STOP` file exists at the project root. The steering hook surfaces the contents of `STEER.md`, also at the project root, to the agent once and then clears it, so a run can be redirected without restarting.